**JSON outputs rule out prefilling**

JSON outputs are the Claude API structured outputs feature that sets the format of Claude's response through `output_config.format`. One feature they don't work with is message prefilling, in which the developer writes the start of Claude's reply. A request that uses JSON outputs can't prefill the response, so the request has to use one technique or the other.